**My plan: override Anthropic's `pdf` skill by committing my own `.claude/skills/pdf/SKILL.md`. Does the repo copy win in Claude Managed Agents?**

Neither copy wins. In Managed Agents (beta), a repository skill that shares a name with an attached skill (one listed in the agent's `skills` array) does not hide it. The agent gets both, and each is announced with its own path. The same rule covers two mounted repositories that define skills with identical names. If you want the agent to have only your version, leave `{"type": "anthropic", "skill_id": "pdf"}` out of the `skills` array. Keep in mind that repository skills load only on cloud sandboxes, are scanned once at session start, and should come from repositories you trust.